"It looked right on the posts I tried" is all a developer can tell a product manager about the new filter for a crowdfunding site's campaign comments. The manager wants a measured accuracy figure before launch.

No special method is needed. Content moderation is a classification problem, because each comment is assigned a label such as flagged or not flagged. The accuracy of a Claude content moderation system can therefore be determined with the same techniques as in the Claude Cookbook's classification recipe, at https://platform.claude.com/cookbook/capabilities-classification-guide.

The developer can use examples of comments that should and should not be flagged, including edge cases such as a backer writing "you killed it" as praise. After deployment, the system should be assessed regularly with metrics such as precision and recall, and the results used to refine the moderation prompt.